**Q: I spotted something called "Cortellis CMC Intelligence" in the Claude marketplace. Did Anthropic compile that regulatory content itself?**

No. Cortellis CMC Intelligence is a listing in the Claude marketplace on claude.com for an MCP connector, and the content behind it comes from Clarivate. The connector is powered by Clarivate's Cortellis CMC Intelligence, and its job is to connect Claude to Clarivate's global regulatory CMC content, which the listing describes as trusted and human-curated. The listing's tagline reads: "Trusted regulatory CMC insights, powered by Clarivate's Cortellis CMC Intelligence." Claude is where a user works with the material, while Clarivate is the company that supplies it.